Base44, the vibe-coding platform, runs each new Claude model through evals (evaluation tests) across different app types. These evals measure latency, cost, and build errors. The team also runs further tests, such as having the model build a Minecraft clone, to see how it handles game physics and mechanics. Anthropic described this process in its July 2026 customer story about Base44 and Claude Fable 5.